**Q: 404 on `/v1/organizations/connector_requests/{directory_connector_id}/requesters`. The URL is right. Does this endpoint even exist?**

It exists, but it looks absent when the beta header is missing. The Claude API's List Connector Request Requesters endpoint requires this header on every request:

```
anthropic-beta: ce-connectors-2026-09-16
```

Leave it out and the response is a `404`, exactly what you would see for an endpoint that isn't there, so the status code gives no hint that the header is the problem. Check that first.

If the header is present, other causes remain. The endpoint also returns `404` when no current member of the organization has asked for that connector. Bear in mind too that the Connectors API is a beta for Claude Enterprise organizations only, excluding Claude Platform (Claude Console) organizations and those with HIPAA readiness enabled.